A wholesale bakery turns cafés' emailed orders into JSON of a fixed layout. Since moving from Claude Sonnet 5.5 to Claude Sonnet 5.6, the job very occasionally crashes on a response that ends for a reason its code has never seen.

That stop reason is `schema_enforcement_failed`. Claude Sonnet 5.6 can return it in the rare case that a response doesn't match the schema, with both structured outputs and strict tool use. The earlier Sonnet and Haiku models that a Sonnet 5.6 migration starts from don't return it, which explains the missing branch.

When it appears, discard the whole response and retry the request. Cap the number of retries so that one awkward email can't loop forever.

The platform matters: Amazon Bedrock returns an error in place of this stop reason, so a bakery deployment there would see the mismatch as a failed call.